**I'd like a dedicated research helper that my main agent can hand work to, with fewer tools and maybe a different model. How is that described in the Claude Agent SDK for Python?**

That helper is a sub-agent, and you describe it with `AgentDefinition` from `claude_agent_sdk`.

```python
from claude_agent_sdk import AgentDefinition

researcher = AgentDefinition(
    description="When the orchestrator should delegate to me",
    prompt="You are a research analyst. Given a question, ...",
    tools=["mcp__myserver__tool_name"],
    model="haiku",
)
```

Each field has one job. `description` states when the orchestrator, meaning the agent that delegates, should pass work to this sub-agent. `prompt` contains the sub-agent's instructions. `tools` is the allowlist for this particular agent. `model` is an optional override, such as `"haiku"`, so you can leave it out.